Farid, a freelancer running several Claude Code agents on his laptop, sees `nothing was sent` after one agent tries to message another. He is tempted to tear down the whole group and start over.

A resend comes first. In a Claude Code agent team, that error means Claude Code couldn't write to a teammate's mailbox file, and one cause is another agent holding the inbox lock for too long. Contention for that lock is transient and clears on retry, so Farid should ask the sending agent to send the message again.

The machine itself is the other thing to examine, since a full disk or an unwritable directory makes the write fail too. He should check his free disk space and confirm that `~/.claude/teams` and the files under it are writable by his user.